# Questions and Answers: Prompt and Notification Hooks in the TypeScript Agent SDK

Hooks are callbacks that the TypeScript Agent SDK invokes at named events, each with a typed input.

**Which hook input gives me the submitted prompt?**
`UserPromptSubmitHookInput` has a required `prompt` string. It may also have a `session_title`.

**Can that hook see images or documents?**
It can read an optional `attachments` array on Claude Code v2.1.348 or later. Every item has a `type` that is `"image"` or `"document"`, and an item may add `media_type` and `file_path`.

**How do I tell a slash command from an MCP prompt?**
Handle the `UserPromptExpansion` event and read `expansion_type`, which is `"slash_command"` or `"mcp_prompt"`. `UserPromptExpansionHookInput` also always includes `command_name`, `command_args` and `prompt`. The one optional field it declares is `command_source`.

**What text does a notification carry?**
`NotificationHookInput` uses `message` for its text, not `prompt`. It includes a `notification_type` string as well, and `title` when one is provided.

**Can one function format all three?**
Yes, by narrowing the `HookInput` union on `hook_event_name`:

```typescript
function feedEntry(input: HookInput): string | undefined {
  if (input.hook_event_name === "UserPromptSubmit") {
    const kinds = (input.attachments ?? []).map((a) => a.type).join(",");
    return `${input.prompt} [${kinds}]`;
  }
  if (input.hook_event_name === "UserPromptExpansion") {
    return `${input.expansion_type}: ${input.command_name} ${input.command_args}`;
  }
  if (input.hook_event_name === "Notification") {
    return `${input.title ?? input.notification_type}: ${input.message}`;
  }
  return undefined;
}
```

The fallback to `notification_type` covers notifications that arrive without a `title`.